Which permissions does an agent's session run with when nobody picks a role for it? A freelance developer building a report-writing agent on Amazon Bedrock asks this before writing any Terraform.

In the Anthropic Terraform provider's `anthropic_beta_bedrock_agent` resource, which manages a Claude Managed Agents agent, the answer is `execution_identity`. It is the IAM role in his own account that a session of the agent can take when its create-session request names no role. He writes it with the role's ARN:

```terraform
execution_identity = {
  aws_role = { role_arn = "arn:aws:iam::111122223333:role/ExampleAgentRole" }
}
```

He cannot leave it out or leave it blank for later. The argument is required, and Amazon Bedrock refuses a create-agent request that names no role, or an empty one, with a 400 error.